**Choosing a type when background multi-agent runs are required**

If the requirement is that a Claude Managed Agents (beta) agent can launch workflow runs, where the server executes a phased program of many agents in the background, the `type` in its `multiagent` block decides the matter. The older `coordinator` type is ruled out, as it only hands tasks to its listed agents. The agent must use, or move to, `multiagent_20261001`:

```python
multiagent={"type": "multiagent_20261001", "workflows": {"type": "enabled"}}
```

Check the platform first, since Amazon Bedrock does not take this type.